**Q: I'm new to Claude Code. I typed `/auto-mode-setup` and it asked about some extra scans before doing anything. What are those?**

`/auto-mode-setup` drafts environment entries for auto mode, the mode in which a classifier reviews tool calls in place of routine permission prompts. Before it scans anything, Claude Code asks how you use the project and offers two optional scans. Each one adds a single source:

1. **Shell history:** it reads the first word of each command in your history.
2. **Home directory repositories:** it reads the remote hosts and names of the repositories under your home directory.

Both are additions to the standard scan, which always covers sources such as the project's `CLAUDE.md`, `README.md`, config files, and git remotes, whether or not you take the optional ones.